Claude Opus 5.6 supports on-demand compaction on Microsoft Foundry (hosted on Anthropic), on Claude Models on Google Cloud (Anthropic managed) and on Claude Models on Google Cloud (Google managed). It is not listed for Microsoft Foundry (hosted on Azure). There, the Opus models with the feature are Claude Opus 5.5, Claude Opus 5 and Claude Opus 4.8. On-demand compaction is the Messages API beta that returns a conversation summary when a request sends the `compaction` parameter and the `compact-2026-09-04` header.